# Design note: where `verifier` and `classifier` appear in the Agent SDK workshop's agent ideas

Among the agent ideas in Anthropic's Agent SDK workshop (anthropics/agent-sdk-workshop) that run on the existing tool library, five are assigned the `verifier` sub-agent, the `classifier` sub-agent, or both. Sub-agents are the named helpers that an agent idea lists, and tool categories are the groups of library tools that it draws on.

**`classifier` without `verifier`.** Both ideas in this group are routing jobs. The Escalation router examines a ticket and determines the team or person who owns it; `classifier` is its only sub-agent, and its categories are `support` and `knowledge`. The Internal help desk handles employee questions by routing them against internal docs; there `classifier` is joined by `researcher`, over the `knowledge` and `memory` categories.

**`verifier` without `classifier`.** One idea fits here. The Runbook auditor holds runbooks up against recent incidents and works out which have gone stale. It lists `verifier` alone, with `ops` and `knowledge`.

**Both together.** Two ideas measure a document against an internal standard, and each lists `verifier` and `classifier`. The Deal desk checks contract terms against standard policy and flags wherever they deviate, drawing on `knowledge` and `support`. Vendor review assesses a vendor's proposal against internal criteria and needs only `knowledge`.

Two pairs are easy to confuse. The Deal desk and Vendor review have identical sub-agents, and their mappings differ only in that the Deal desk adds `support`. The Deal desk and the Escalation router have identical tool categories, `knowledge` and `support`, and their mappings differ only in that the Deal desk adds `verifier`.